**Is `indeterminate` by itself enough to know whether I should show an approve button?**

Not by itself. In a Claude Managed Agents `auto` evaluation, `reason_code: "indeterminate"` says only that the server reached no determination about the call. It pairs with two different outcomes, so read `evaluated_permission` alongside it:

- With `"ask"`, the call is paused for your approval, and you answer with a `user.tool_confirmation` event.
- With `"deny"`, the server did not hold the call for approval, so nothing is waiting on you.

Show the button only in the first case. A `user.tool_confirmation` for an event whose `evaluated_permission` is anything other than `"ask"` is rejected with a 400.